`aws-external-anthropic:RevealAccountComplianceReviewItem` grants `GET /v1/compliance/review/items/{id}` on Claude Platform on AWS, where every API route maps to an AWS IAM action. It is one of three compliance review read actions whose names start with `Reveal`. `RevealAccountComplianceReviewNotices` handles `GET /v1/compliance/review/notices`. `RevealAccountComplianceReviewCases` handles two routes, the case list at `GET /v1/compliance/review/cases` and a single case at `GET /v1/compliance/review/cases/{id}`. In CloudTrail, all three are Management events, the class used for control-plane operations.